# Rules and reasons for an MCP tunnel host (Claude Enterprise, Docker Compose)

Each rule below covers a mistake that is easy to make while writing the deployment files for an MCP tunnel, the stack that connects MCP servers in your network to Claude Enterprise.

**Look for an existing `mcp-tunnel` directory before creating one.** This deployment directory contains `.env`, `docker-compose.yaml`, `config` (with `mcp-proxy.yaml` and `tunnel-client.yaml`) and `data`. When a stack on the host already runs from a directory with that name, pick another install name. *Reason:* a second install under the same name replaces the running stack's containers and can overwrite its files.

**Stay in that directory.** *Reason:* the rest of the setup commands are run from it.

**Get an Owner to confirm `TUNNEL_ID` and `TUNNEL_DOMAIN`.** They look like `tnl_01...` and `abc123.tunnel.anthropic.com`, and should match the tunnel's page. Helm installs keep them in `values.yaml`. Another install of an existing tunnel reuses both. *Reason:* a wrong domain goes undetected by the setup component.

**Write no `ports` entries.** Also keep unrelated containers off the Docker network that Compose creates, and restrict who may run processes on the host. *Reason:* `mcp-proxy` performs no authentication of its caller, so whatever reaches the proxy reaches your MCP servers.

**If the network has a forward proxy, set `HTTPS_PROXY`, leave `HTTP_PROXY` unset, and skip `NO_PROXY`.** The `HTTPS_PROXY` address begins with `http://`. *Reason for skipping `NO_PROXY`:* connections to Anthropic are the only ones that use the forward proxy. Where that proxy demands credentials, the better route is a rule that lets the stack pass without them.